**Q: My PostToolUse hook in Claude Code returns decision "block", but Claude clearly still read the tool's output. Isn't block supposed to hide it?**

No. On the `PostToolUse` event, which fires after a tool completes, `decision: "block"` places your `reason` text next to the tool result. The `reason` field is the explanation shown to Claude when `decision` is `"block"`. Claude receives that explanation and still sees the original output beside it, so this is a way to give feedback rather than to withhold anything.

To change what Claude reads, return `updatedToolOutput`, which replaces the tool's output before it is sent to Claude. Its value must match the tool's output shape. Neither field undoes the call, because the tool has already run by the time the hook fires.